Having watched an automated reviewer comment harmlessly for a few weeks, an engineering manager named Helene wants it to start asking people for approvals. She also wants nobody to alter the reviewer without its owners seeing the change.

The pull request review crew (`pr-review-crew` in anthropics/claude-quickstarts) starts in observe mode. To switch it to enforce mode, Helene edits `crew.toml` on the default branch, setting

```toml
mode = "enforce"
```

and listing GitHub logins under `reviewers`.

She then lists `.github/` and `tools/pr-crew/` in `CODEOWNERS` and turns on "Require review from Code Owners". The first folder holds the workflow and the second holds the crew, so a change to either needs its owners. Enforce mode also needs branch rules, including requiring the check `review-crew / people`.